Among the output of a `/math-proof:siege` run, a postdoc in probability finds `DIR/r3_q2.partial.md`, which seems to hold a whole proof, and `DIR/r3_verify.partial.md`, which lists two gaps and stops before any verdict. How much does either count?

In this skill of the math-proof Claude Code plugin, a `.partial.md` file holds the unfinished notes of an engine (a worker) that was cut off. The FINALIZE BRIEF tells the judge, which writes the final `proof.md`, to treat such notes as unverified. A proof in one is "a lead to check, not a result". The cut-off verify report is still useful in part: the gaps it lists are worth checking. Its missing final verdict, however, tells nothing either way, neither that the draft passed nor that it failed.